**Do I need to paste AWS's signing keys into Claude?**

*Never set up OIDC federation before. I gather the Claude side has to check the STS token's signature. Where do I download the keys to upload?*

There's nothing to upload. Your account's STS issuer URL exposes a public JWKS endpoint, which is the published set of signing keys. For that reason, a Claude federation issuer for AWS STS uses discovery mode, set with `"jwks": {"type": "discovery"}`. The full issuer definition needs three fields:

```json
{
  "name": "aws-sts",
  "issuer_url": "https://<uuid>.tokens.sts.global.api.aws",
  "jwks": { "type": "discovery" }
}
```

Replace the `issuer_url` placeholder with your own account's URL, shown under **IAM > Account settings** once outbound web identity federation is enabled.